The CMEK confirmation checkbox states that you have read the documentation for customer-managed encryption keys, and it appears at a different point in each Claude product. Claude Enterprise shows it while you add the key, before you click **Continue**. Claude Platform shows it while you attach the key to a workspace, after **Save** and before **Confirm**. In both cases the checkbox is part of the step that can't be undone.